At a wine auction house, a cataloguer raises the spending cap on a stalled lot-description job, and the developer needs a signal for switching the screen back to "in progress".

In Claude Managed Agents (beta), raising or removing the session's budget resumes the dynamic workflow runs (multi-thread jobs) that the budget paused. Each of them gets a `workflow_run.status_running`, including a run that had no thread at work when it paused, so that event is the per-run signal. The session reports `running` again unless a call is waiting on the client, which makes session status the weaker indicator.

One case needs different handling. If the cataloguer had pressed the app's stop button, which sends `user.interrupt`, and that paused a run, the budget change might not resume it. The app should send a `user.message` asking the agent to resume.